**Prioritizing a widespread, significant bug in an MCP SDK**

Consider a bug in a Model Context Protocol (MCP) SDK that is significant and reaches many users but does not meet the critical definition used for `P0`, namely a core functionality failure or a high-severity security vulnerability. The triage labels that MCP SDK repositories must use have a level for this case. Provided the issue is actionable, since priorities are assigned only then, the maintainer labels it `P1`.